Step 6 of the client-intake skill in Anthropic's claude-for-legal legal-clinic plugin is the supervision flag check. It reads the supervision style and flag triggers from the clinic's CLAUDE.md configuration file. Claude is told to note a flag when two conditions both hold: a formal queue or configurable flags are enabled, and a trigger is present. Example triggers are a deadline mentioned, a domestic violence indicator, and immigration status at issue. When the clinic uses a formal queue, the intake summary is marked "QUEUED for [professor]."